**The Zoom meeting window shows up fine in my Windows app, but I never actually get into the meeting. I suspect I'm passing something wrong in the join details, like the role or password. Plausible?**

That is where the Zoom plugin's Meeting SDK Windows runbook would send you. In its fast decision tree, the symptom "UI loads but cannot join" points to a wrong role, ZAK or password field, or to invalid meeting data. The ZAK is the credential the runbook lists for host start flows when needed, and the meeting identifiers it names are `meetingNumber` and the password. Check those values along with the role you are joining as. The runbook belongs to the Zoom plugin, a partner-built Claude plugin.